Asked how to call the Claude API from a public library's reading-recommendation kiosk, Kwame's coding agent ran `search_docs` and returned passages about the kiosk vendor's hardware. The tool name had looked right, so he had not questioned it.

Tool names are not unique across MCP servers, the servers that supply an agent with tools. Any of them can offer something called `search_docs`, and the name alone does not make it part of the Claude Platform docs MCP server. The test is the server's name: a tool belongs to the Claude Platform docs MCP server only when that name contains `claude-platform`.

Kwame checks which server the tool came from. If no server in the session passes the test, the Claude Platform tools are not available, and the agent reads the page from platform.claude.com with a web fetch tool or `curl`, where URLs ending in `.md` return Markdown.